Looking up, changing or removing one member of a workspace targets /v1/organizations/workspaces/{workspace_id}/members/{user_id}. With the Anthropic Go SDK (anthropic-sdk-go), the string to pass after the context is the user's ID; the workspace ID does not go there. A lookup is a GET through `client.Organization.Workspaces.Members.Get` with `anthropic.OrganizationWorkspaceMemberGetParams`. A change is a POST through `.Update` with `anthropic.OrganizationWorkspaceMemberUpdateParams`. Both yield `*anthropic.WorkspaceMember`. A removal is a DELETE through `.Remove` with `anthropic.OrganizationWorkspaceMemberRemoveParams`, and it yields `*anthropic.OrganizationWorkspaceMemberRemoveResponse`.

```go
member, err := client.Organization.Workspaces.Members.Get(ctx, userID, query)
updated, err := client.Organization.Workspaces.Members.Update(ctx, userID, params)
removed, err := client.Organization.Workspaces.Members.Remove(ctx, userID, body)
```